After new measurements came in, a process engineer needs to redo the write-up for a defect. A colleague has already done root-cause work on it, and she worries that a rerun will create a duplicate entry or erase that work. The `ncr-writeup` skill in Claude for Manufacturing guards against both with the rule "One NCR, one row," where an NCR is a nonconformance report and the row sits in the site's Quality Register.

The skill tells Claude to read the existing row first, if there is one, and carry forward every field that `ncr-writeup` does not own. A second run on the same NCR therefore overwrites its row but keeps the 8D fields that the `root-cause-capa` skill wrote. Claude then `set`s the row, `list`s the collection, computes the register in code and publishes it.